A development volunteer at a youth literacy nonprofit is filling out a federal funding application. The number of children served looks small on the page, and she is tempted to round it up and add a phrase about strong results.

The gotchas file of the grant-rfp-writer skill, in Anthropic's small-business plugin, treats inventing past performance or outcomes as "a legal exposure, not a writing choice," and notes that a single sentence creates it. According to the file, the certification page on a federal application states that the submission is true and complete, and false statements carry consequences under the False Claims Act.

The file's bad example claims "over 500 students annually" when the real figure is 380, and cites "strong outcomes" that have no source. The volunteer should use only figures she can document. The plugin's README adds that the plugin does not provide legal advice.